Someone on the leadership team asks a nonprofit's technology manager what will be measured once staff start using Claude Enterprise and how long information will be kept. She holds the Owner role and could answer alone, but she doubts that the call is hers.

Both questions make up the Visibility decision, covering measurement and retention. It involves the Owner and those who answer for data risk, such as security, legal or compliance, wherever that function lives in the organization. Visibility is one of the two Claude Enterprise rollout decisions that usually land beyond the Owner, the other being Spend.

Her part is preparation. She gives the data-risk owner three things: the options, her own recommendation, and what each option costs to change.